The platform team at Felix's energy company keeps its signing keys in Google Cloud, and he wants the key for publishing their Model Context Protocol (MCP) server to live there too.

DNS authentication for the official MCP Registry (currently in preview), which proves a domain through a TXT record, can use a Google KMS key. Felix logs in with the gcloud CLI, sets the project, creates a global keyring and creates an Ed25519 signing key:

```bash
MY_PROJECT="myproject"
MY_KEYRING="mykeyring"
MY_KEY_NAME="mykey"

gcloud auth login
gcloud config set project "${MY_PROJECT}"
gcloud kms keyrings create "${MY_KEYRING}" --location global
gcloud kms keys create "${MY_KEY_NAME}" --default-algorithm=ec-sign-ed25519 --purpose=asymmetric-signing --keyring="${MY_KEYRING}" --location=global
gcloud auth application-default login
```

The last command enables Application Default Credentials (ADC), which lets the `mcp-publisher` tool sign with the key. A `mcp-publisher login dns google-kms` attempt then shows the public key for the TXT record.